**Two uses of synthetic test cases**

Synthetic test cases, in the Claude Cookbook recipe "Generate synthetic test data for your prompt template" (August 2024, Python), are values that Claude makes up for a prompt template's variables. They serve two purposes. The first is evaluation: substituting them into the template shows how Claude performs on realistic inputs. The second is prompt improvement: each test case can be paired with a golden answer, the ideal output for that input, and placed in the prompt as one of several multishot examples.